EvenUp is a legal-industry startup based in North America that builds an AI platform for personal injury (PI) law firms. Its customers range from solo practitioners to multi-state firms, and they use the platform across the whole lifecycle of a case. According to Anthropic's customer case study on the company, EvenUp built the platform around a single idea: an injury victim's case shouldn't be weaker just because their firm is smaller.